The agent toolset in Claude Managed Agents is a prerequisite for working with a mounted memory store. A memory store (beta) is a set of text documents that persists across sessions and appears as a directory in the session's sandbox. The agent reads and writes that directory with file tools, and those interactions require the agent toolset. Enable it when you create the agent.